Devin works in procurement and is buying software for several departments. Legal asked him to note which purchases might count as high risk in Europe, and he does not know which fields that label covers.

The `/ai-inventory` skill (ai-governance-legal plugin, anthropics/claude-for-legal) summarizes the eight EU AI Act Annex III high-risk areas, tagged for verification against the current Act:

1. Biometric identification and categorization
2. Critical infrastructure
3. Education and vocational training
4. Employment, worker management and access to self-employment
5. Essential private and public services
6. Law enforcement
7. Migration, asylum and border control
8. Administration of justice and democratic processes

If a system matches one of them, the skill tells Claude to set its tier to `high_risk` and to note the Annex III area and subsection that matched, such as Annex III(4)(a) for recruitment selection.